A holding company owns a fleet-maintenance app and a fuel-card app, each with its own Anthropic organization. To keep cloud costs simple, its platform engineer wants both to write Claude data to a single bucket, and to try a temporary encryption key that can be detached later.

Neither idea works when setting up a workspace with Enterprise Frontier Safeguards (EFS) on Claude Platform. After one organization attaches its bucket, no other Anthropic organization can use that bucket for customer-owned storage. If the fleet-maintenance organization attaches it first, the fuel-card organization needs a different bucket.

The key has a similar constraint. A customer-managed key is optional, but attaching one to the workspace is permanent. The engineer should decide which organization owns which bucket, and which key is meant for long-term use, before selecting them in **Create workspace** in the Claude Console or naming them in an Admin API request.